A lab assistant regards typing as the harmless part of her desktop agent's job, since it only enters sample labels into a spreadsheet. The same desktop also has a terminal and an application launcher, and she has set keystrokes to go through unreviewed.

On a desktop driven by the beta computer toolset of the Anthropic TypeScript SDK (`computer_toolset_20260801`), whatever is typed runs as a command when a terminal, a run dialog or a launcher is focused. A page, a document or a message on the screen can also try to make the model type into the wrong window. She should gate typing with `confirm`, the callback asked before each call, where only `true` approves. Her callback asks a person when `ctx.member`, the tool's name, is `type`, `key` or `hold_key`, and also when a click, scroll or drag carries `text`, because that text can press any key.